Seconds after replacing the connection secret for a snowplow-routing assistant, a city contractor's developer braces for errors. None arrive, the assistant keeps reaching the internal route tools, and he suspects the replacement failed.

This behavior is expected. On an MCP tunnel, the Claude Platform research preview that routes traffic to MCP servers in a private network, **Rotate token** in the Claude Console invalidates the current tunnel token and issues a new one. It leaves alone any cloudflared connections that were already established, which is why requests still get through.

The job is not finished, though, because the old token is now invalid. He reveals the new token with **Show token** in the **Connection** section of the tunnel's detail page, copies it into the tunnel stack's secret store, redeploys the stack inside the network, and lets the old connections drain.